Devon leads a small engineering team and is tired of rebuilding every prototype before it can go live. He wants to know whether the tool used for experiments and the system that runs in production can share a foundation.

OffDeal, an AI-native investment bank, works this way. According to Anthropic's OffDeal case study, its team can prototype new capabilities in Claude Code and push them to production almost overnight. The reason given is that both environments run on the same SDK. That SDK is the Claude Agent SDK, a collection of tools that helps developers build agents on top of Claude Code. OffDeal built its production agent, Archie, on that SDK, so a capability first tried in Claude Code moves into an environment that runs on the same SDK.